**What knobs exist past automatic mode in Claude prompt caching?**

There are two, and they solve different problems.

The first is placement. Put an explicit breakpoint on the static prefix, meaning the leading content that stays the same between requests. This fits when many independent conversations share that prefix, or when its layers change at different rates, for example tool definitions that rarely change alongside instructions revised more often. Nothing dynamic may sit above the breakpoint.

The second is timing. When gaps between Claude API calls run longer than five minutes, use the 1-hour TTL (the cache's time to live) or a keep-alive that holds the cache warm. The longer TTL has a limit: calls that are hours apart fall outside its reach.